An identity engineer named Henrik is asked to secure logins for his team's Model Context Protocol (MCP) deployment. He sketches a custom field that would tie each login response to the server that produced it.

He does not need to invent one. MCP proposal SEP-2468 (created 2026-03-25, Final) considered MCP-specific issuer binding fields and rejected them in favor of established OAuth and OpenID Connect mechanisms. It extends the issuer (`iss`) value, already used in OpenID Connect and JWT-based token validation, to MCP authorization responses.

Three benefits are given: existing ecosystem knowledge and tooling carry over, no MCP-specific security mechanism is introduced, and deployments get clear, auditable security. Henrik should have the authorization server send `iss` as RFC 9207 defines it and have clients validate it, checking the current MCP specification for today's requirements.